One paid turn is the price of seeing the plan that governed a workflow run. With the Claude Managed Agents beta, events reveal phase names and thread inputs, but the complete text comes from the agent that wrote it, prompted within the same session to write it out. That text is the dynamic workflow, and the turn spent printing it is charged in the session that holds the run.